**Q: Hi! I'd love to get a small slide deck with a chart out of Claude through the API. How do I tell it what goes on each slide?**

Describe each slide in plain language: its title, any subtitle and the chart data. The Anthropic-managed `pptx` skill, used in beta through `client.beta.messages.create()` in the Python SDK together with the code execution tool, builds the slides from that. The Claude Cookbook tutorial "Introduction to Claude Skills" (October 14, 2025) sent this user message:

```text
Create a simple 2-slide PowerPoint presentation:
Slide 1: Title slide
- Title: "Q3 2025 Results"
- Subtitle: "Acme Corporation"
Slide 2: Revenue Overview
- Title: "Quarterly Revenue"
- Add a simple column chart showing:
- Q1: $12M
- Q2: $13M
- Q3: $14M
Use clean, professional formatting.
```

That example is intentionally small, with 2 slides and 1 chart, to minimize generation time.